**Q: A colleague told me Anthropic's 2026 State of AI Agents Report basically says agents are still lab experiments that companies are only toying with. Is that a fair summary?**

No, your colleague has it backwards. The 2026 State of AI Agents Report, published by Anthropic, said that over the preceding several months AI agents had moved out of the experimental stage. Its wording is that agents went "from experimental technology to infrastructure that enterprises use in production." By agents, the report means systems that reason through problems, make decisions and act autonomously. That statement is Anthropic's own characterization of the period leading up to the report, which draws on a survey of over 500 technical leaders in the United States conducted with the research firm Material.